**Q: Does every change in Harness Loop have to go through the UI design step first, even when no screen is touched?**

It doesn't. In Harness Loop by Thinh Le, a plugin that gives AI coding agents a five-stage process, the harness-ui-design skill is stage 1 and is marked as conditional. It is meant for use before building or changing a user-facing interface.

The plugin's listing names three such cases: new screens, visual changes, and a project's first design system. When the skill does apply, its purpose is to fix design decisions ahead of the build, including tokens, type scale and layout. The designer agent owns this stage, and harness-tech-design follows it as stage 2.